**MCP traffic classification by firewalls**

Model Context Protocol (MCP) traffic is a category that a firewall or secure web gateway can assign to Claude Desktop's connection to a managed MCP server, which is a server an administrator configures for the organization's users. Equipment that classifies the connection this way can block it even when the server's host is already allowed. Allowing the host is therefore not always enough. Ask the network team specifically to allow MCP traffic to that host, and have the user sign in to the server again afterward.